A computer science teacher, Mr. Okafor, wants Claude to help check his students' web projects on his own machine. He wonders what form the checks will take, and whether he has to start and stop each project's server by hand.

The webapp-testing skill in Anthropic's anthropics/skills repository answers both questions. A skill is a folder of instructions and scripts that Claude loads for a task, and this one tells Claude to test local web applications by writing native Python Playwright scripts. The checks are therefore Python files.

For the servers, the skill bundles a helper script, `scripts/with_server.py`. It manages server lifecycle, and it supports multiple servers, which matters for a student project that has both a backend and a frontend. The skill says to look at its usage first:

```bash
python scripts/with_server.py --help
```